The 400 for `ant__...` custom tool names in Claude Managed Agents (beta) refuses a new session after looking at three places. One is the session's own agent, after any overrides. Another is the roster, the agents a coordinator can delegate to. The last is `workflows.predefined_agents`, the agents listed for dynamic workflow runs. A custom tool whose name starts with `ant__` on an agent in any of these places is enough for the refusal. Existing sessions go on.